A car-rental firm's platform engineer has a tidy-up script that deletes every stored credential in a Kubernetes namespace except the newest. She wants to run it after correcting the tunnel ID behind the firm's reservation assistant.

On a Helm install of a Claude Enterprise MCP tunnel, the cleanup is selective, so the script is the wrong tool:

- Delete any `tunnel-setup` Secret.
- Delete the old connect token Secret only if a new connect token was stored during the correction. Its name is the one recorded from `tunnel.connectTokenSecret` before switching to the new Secret.
- Keep the `mcp-tunnel` Secret. An install with another install name uses that name in place of `mcp-tunnel`.

If she never stored a new connect token, there is no old Secret to remove. For research preview tunnels, these instructions cover release 3.0.0 or later only.